Messages API async tools and Claude Managed Agents async tools share a name but are distinct features that divide the work differently. With the Messages API version, the developer's code informs the model that a call is still running and sends the result later. With the Managed Agents version, the server performs that role, and each call gets at most one result.